**Handing a shared login to the next Claude Desktop user**

Separate computer logins are preferred in an Enterprise Admin Console deployment, but sometimes people have to share one. The aim then is that each person who sits down signs in to Claude Desktop with their own Claude account. Earlier conversations remain visible to everyone in the organization on that login regardless, since signing out removes no history. Administrators should ask every user, on finishing, to open the account menu and choose **Log out**.